**Adding a second reference, keeping the first**

A second reference restores discrimination to a pairwise eval of a Claude app once a variant has saturated near 100% win rate against the original frozen reference, the baseline outputs saved to disk. It is created by freezing that high-scoring variant's outputs. The original reference is not replaced. From then on the eval carries two win-rate columns forward, one for each frozen set of outputs.